The backup step comes first when an IT administrator restores the earlier Claude for M365 store on Windows. With every Office app closed, Outlook included, the administrator runs the export script used before a device is rebuilt, pointing it at a new output folder outside the Office folder, since the script replaces an earlier export. The script copies only older-format stores and can skip one it doesn't recognize. Before any Office app opens, the administrator therefore also copies each `https_pivot.claude.ai_0*` folder into the output folder, using one new subfolder per `IndexedDB` folder and noting its path. The output folder is treated as a secret.